A developer is connecting a recipe-suggestion backend on Azure App Service to the Claude API. She created a new Entra app registration with `requestedAccessTokenVersion` set to 2, and a decoded sample token shows `"ver": "2.0"`. Now she is clicking through the Claude Console's **Connect workload** wizard on the **Microsoft Entra** tile, tempted to accept every preselected option.

One preselected option does not fit her tokens. The wizard sets up Workload Identity Federation, which exchanges an Entra token for an Anthropic access token, and its **Token issuer** selector starts on v1. That default exists for tenants whose existing registrations emit v1.0 tokens.

Because her registration produces v2.0 tokens, she should change the selector to **v2.0 (login.microsoftonline.com)**. A v2.0 token carries `https://login.microsoftonline.com/<TENANT_ID>/v2.0` in its `iss` claim, and the registered `issuer_url` has to match that claim exactly.